Before any new software version reaches the trading-card shop chain's Macs, Rosa likes to try it on one machine first. Claude Duet for Mac gets ahead of her: it downloads updates by itself and usually installs them when the user quits.

To take over the schedule, she sets `disableAutoUpdates` in a configuration profile for Claude Duet's preference domain:

```
Preference domain: com.anthropic.aibo.macOS
disableAutoUpdates: true
```

With `true`, automatic updates are off. The key also turns off Check for Updates, the command normally found at Claude Duet > Check for Updates, so staff can't use it to fetch a version manually. Rosa must therefore deploy each new version herself. The value counts only when the profile enforces it, and it belongs in this separate profile, not in Claude Desktop's.